The Android Session Join Pattern, an example in the Video SDK skill of the partner-built Zoom plugin (anthropics/knowledge-work-plugins on GitHub), closes with two notes beneath its Kotlin `joinVideoSession` function. One of them concerns permissions and reads: "Keep camera/mic permissions and denial handling explicit." The advice covers both the camera and microphone permissions themselves and the way the app handles a denial of them.